**The presentation pass and its seven anti-patterns**

The math-olympiad plugin, kept in Anthropic's claude-plugins-official GitHub repository, is a competition math solver with adversarial verification. Once a proof has been verified correct, its skill runs a presentation pass: a fresh subagent, one without the context of the discovery, looks for the cleanest way to write the proof. The reference file for this step, `presentation_prompts.md`, names seven anti-patterns that the presentation agent should flag and fix:

1. discovery-order exposition
2. overkill constructions
3. proof by intimidation
4. unnecessary generality
5. orphan lemmas
6. unlabeled case splits
7. missing signposts

Two of these concern how the written proof is arranged.

Discovery-order exposition is a write-up that retells the search for the proof. The file's illustration is "First I tried X, which led me to notice Y…". Its verdict is that the reader doesn't care about that path, so the agent should simply state Y. This agrees with the prompt given to the subagent, which says: "The order it was discovered in is almost never the order it should be read in."

An orphan lemma is a lemma that is stated, proved, cited once and three lines long. The agent is told to inline it, which means folding its argument into the main proof. The same prompt gives the general rule on lemma granularity: inline a lemma if it is used once and its proof is at most three lines, and keep it standalone if it is used twice or if its statement alone clarifies the structure.